Q: A teammate wants to delete the `(String)` cast in `previousMessageId((String) null)` as noise. It's in our Claude cache diagnostics setup in Java. Safe to remove?

A: Keep it. In the Claude API Java SDK, a bare `null` makes that call ambiguous, and the cast is what resolves it. The null value belongs on the first turn of the conversation; each later turn passes the id of the previous response instead. Cache diagnostics is a non-beta feature on `client.messages()`, and the block you want cached still has to be marked with `CacheControlEphemeral`.

```java
// First turn
.diagnostics(DiagnosticsParam.builder().previousMessageId((String) null).build())

// Later turns, where previous is the prior response
.diagnostics(DiagnosticsParam.builder().previousMessageId(previous.id()).build())
```